If Claude Code opens in fullscreen rendering again right after a fullscreen session crashed during startup, with no drop to the classic renderer, an older install is one explanation; having `CLAUDE_CODE_NO_FLICKER=1` set is another. Older releases had no fallback and went on launching the research preview renderer despite the failure. That earlier behavior belongs to versions of Claude Code before v2.1.236.